**How much detail about data capture goes in the protocol itself, and how much can wait for another document?**

Section 10.1.9.1, "Data Collection and Management Responsibilities", of the NIH/FDA clinical trial protocol template in Anthropic's anthropics/healthcare repository splits the work. The protocol gives the type or types of data capture and any data standards or common data elements used in the trial. It specifies whether capture is paper or electronic, distributed or central, and batched or ongoing, along with related requirements, and it states the expected time for submitting case report forms (CRFs).

Further detail belongs in the MOP or the data management plan. That covers detailed descriptions of source documentation, the CRFs, instructions for completing forms, data handling procedures and procedures for data monitoring.